To have Claude summarize the front of a conversation, take a request that has already gone out and reuse its `messages` without changes. Keep the same model as the conversation, along with the same `system`, `tools` and `thinking`. Then add `"compaction": {"type": "summarize"}` and make `max_tokens` big enough to hold the summary. The result is an on-demand compaction request, part of the Claude API beta `compact-2026-09-04`.